Before a planning meeting, a finance lead called Diego has to know what information an automated hiring-market report would contain, because he needs pay figures and timelines for his headcount plan.

The `talent-scan` command, part of the chief of staff agent in Anthropic's `anthropics/claude-cookbooks` repository, tells Claude to analyze and report on six items:

```
Analyze and report on:
1. Talent availability in target markets
2. Competitive salary ranges
3. Required skills and experience levels
4. Estimated time to hire
5. Recommended sourcing channels
6. Top candidate profiles (if using GitHub)
```

Items 2 and 4, salary ranges and time to hire, match Diego's two questions. The other items cover how available talent is, which skills and experience the role requires, and where to source people. Only the sixth carries a condition: top candidate profiles are requested if GitHub is being used.